A developer of a warehouse inventory chatbot tries to open his app to customers, but the Claude Console won't let him proceed. He edited a field on one tab an hour ago and never saved it.

The Console blocks publishing a Linked billing app (Claude Platform OAuth, beta) until unsaved changes are saved. With the Admin role, he saves them, clicks **Submit for review** on the app's page, and completes whichever dialog steps appear:

1. **Prove your domain:** add the TXT record where he manages his domain's DNS, click **Check**, and click **Continue** once the domain reads **Proven**.
2. **Include your connectors:** choose whether to include any, after reading how connectors are submitted with the app's review.
3. Terms: select the checkbox accepting the Linked Billing Beta Terms, which the dialog calls the Linked Billing Terms.

He finishes by clicking **Submit for review** a second time.